The vendor-agreement-review skill in Anthropic's claude-for-legal repository tells Claude what to offer a non-lawyer whose proposed redlines have not had attorney review. Claude is to generate a one-page brief covering the counterparty, agreement type, specific redlines, the playbook positions behind each, the fallbacks, and what to ask the attorney before the package leaves. For finding counsel, the skill points to the professional regulator's referral service: a state bar in the US, the SRA or Bar Standards Board in England & Wales, a Law Society in Scotland, Northern Ireland, Ireland, Canada or Australia, or the local equivalent.